**Telling apart three web identity messages on Claude Platform on AWS**

Claude Platform on AWS is run by Anthropic behind an AWS gateway. That gateway calls `sts:GetWebIdentityToken` server-side, mints a JWT (a signed token), and forwards it to Anthropic. Three messages mention web identity, and each has its own fix. Ask where the message appeared.

**On the sign-up page?** "Sign-up failed: Failed to enable OutboundWebIdentityFederation" on first submit is cleared by clicking **Continue** again, as the IAM enablement can take a moment to take effect. Another one-click case comes after the setup link: "Signed in as a different account" is answered with **Log out and continue**, which reauthenticates with the email address entered.

**On every API request?** `"Outbound web identity federation is disabled for your account"` concerns the whole AWS account. Every account starts with this STS capability disabled, and leaving it that way is the most common setup error. Turn it on once for each account, then verify:

```bash
aws iam enable-outbound-web-identity-federation
aws iam get-outbound-web-identity-federation-info
```

The second command also retrieves the account's issuer URL. An `[ERROR] (FeatureEnabled) ... already enabled` response to the first command means the setting was on already.

**In a 403 `permission_error`?** When the error names `sts:GetWebIdentityToken` or `sts:TagGetWebIdentityToken`, the problem lies with one IAM principal's permissions. Grant both actions to the principal that the message names. Together with `aws-external-anthropic:CreateInference` on the workspace, they make up the IAM permission to call the API.